# Anthropic's bucket checks: when they run, what they record, whom they notify

Enterprise Frontier Safeguards (EFS) lets a workspace use storage that the customer owns. The feature is in beta and is offered under the organization's agreement with Anthropic, for example the Internal use only terms, the Commercial Terms of Service and the Service Specific Terms. Anthropic checks these buckets, and some of what follows a check depends on the platform.

**Timing.** One check happens before a workspace first uses a bucket. A second kind runs once a day on each bucket that a workspace uses and on each bucket in the **Draining** status, meaning one that a workspace used earlier and none uses now. The daily check has a gap: it can succeed while the bucket's IAM roles for Transcripts and Safety Cases are failing.

**Recording.** For an Amazon S3 bucket, the Admin API fields `healthy` and `last_checked_at` hold the outcome and time of the latest check. Activation sets them, and so does passing the check that precedes attachment as `safeguards_storage`. On Claude Platform the daily check sets them too, provided it reaches a result. A day without a result leaves the earlier values in place, even if the bucket has stopped working.

**Notification.** A failed check usually produces an email, including for a **Draining** bucket. The usual recipients are:

- The person who completed the organization's setup, on Claude Platform on AWS and on Claude Models on Google Cloud (Anthropic managed).
- Otherwise, the members of the organization who can manage encryption keys.